**Will invented examples look like real work?**

Gareth administers AWS accounts for a publishing firm. A developer proposes letting Claude write the sample requests that test their coding assistant's prompt, and Gareth doubts they will resemble anything his team would ask.

The Claude Academy course "Claude with Amazon Bedrock" shows what such a generated evaluation dataset contains. The course asks Claude for 3 AWS-related tasks requiring Python, JSON, or Regex solutions, and the resulting dataset holds realistic tasks such as:

- extracting account IDs from ARNs
- writing JSON schemas for EC2 configurations
- creating regex patterns for S3 bucket names

To judge for himself, Gareth can have the developer run the course's Python `generate_dataset()` function, which makes that request to Claude, save the result to `dataset.json`, and read the tasks. A set of three serves initial development only.